Lucía drives a delivery route and uses Claude Free on her phone during breaks to practice English. She has no computer nearby and wants to change whether those practice chats are used to make future models better.

She can do it from the phone. Consumer accounts such as Claude Free, Pro and Max have a model improvement setting called "Help Improve Claude". On a mobile device:

1. Select your name from the settings menu.
2. Select Settings.
3. Select Privacy.
4. Under "Help Improve Claude", click the button to toggle it off or on.

If Lucía switches it off, Anthropic stops using her new and previously stored chats and coding sessions for future training. Data in training already underway or in finished models remains included, and conversations flagged by safety classifiers may still be used for trust and safety purposes.